`allowedEgressHosts` in Claude Desktop on 3P determines how commands in the sandboxed shell, the isolated environment for task commands, reach the network. With a list of hosts, commands get out only through a filter inside the sandbox, and a program that ignores proxy variables has no route around it. When the list contains `*`, the filter is off and commands make their own connections. On macOS and Windows they then receive the proxy only as `HTTPS_PROXY`, `HTTP_PROXY` and `NO_PROXY`, so a program that ignores those variables connects directly.